A build engineer finds that one toolchain in his Windows user directory is invisible inside the sandbox, although the setup finished without failing and neighbouring tools work.

Anthropic Sandbox Runtime (srt), with Windows support in alpha, makes parts of the profile readable through its profile read grant, which writes entries to the access lists of files and directories. When an object was to be made readable and its access list cannot be written, the grant reports it as `notGranted`. The object stays unreadable to sandboxed commands. Where it is a directory whose children are granted one by one, nothing beneath it is granted either.

He can check for such items with `srt-win profile status` or `getWindowsProfileReadStatus()`. A `notGranted` object does not make the grant fail or leave it incomplete.